**Building a "how hard should it try" slider**

Yuki is adding a slider to a writing assistant so users can choose how much work Claude puts into an answer. Users can also switch models, and she does not want the slider to offer a notch the chosen model lacks.

The setting is effort (reasoning_effort), and the Claude Models API (`GET /v1/models`) describes it per model in `capabilities.effort`. The `supported` boolean says whether the model supports effort at all. Separate entries cover the levels `low`, `medium`, `high`, `xhigh` and `max`, each with its own `supported` boolean. The `xhigh` entry may be null.

```bash
curl -s https://api.anthropic.com/v1/models \
    -H 'anthropic-version: 2026-10-21' \
    -H "Authorization: Bearer $ANTHROPIC_API_KEY" \
  | jq '.data[] | {id, effort: .capabilities.effort}'
```

Yuki hides the slider when `effort.supported` is false. Otherwise she draws one notch per supported level and skips `xhigh` when it is null.